**Q: I'm new to this. I added the Palmate plugin to Claude, and I figured its skill only applies if I say the word "Palmate". Is that how it works?**

No, the description is wider than that. The Palmate plugin includes a skill named palmate, and its description says to use it whenever the user mentions Palmate, their chatbot, live support or WhatsApp business messaging. The examples it lists include reading or analysing bot conversations, statistics and reports, and working with WhatsApp templates and contact lists. A question about your chatbot's statistics or your WhatsApp contact lists falls within the skill's stated scope even if Palmate isn't named.